At a department meeting about adopting Claude, a junior associate asks whether automating contract comparison and marketing review means fewer lawyers. The department head wants to cite someone who has built such workflows.

Mark Pike, a product lawyer and Associate General Counsel at Anthropic, addressed the question in Anthropic's December 8, 2025 article on how its legal team uses Claude. "We're not replacing lawyers," he said. "We're pushing out the frontier of what's possible. We're empowering them with the skills and tools they need to get their best work done."

The statement is Pike's view of his own team's work. It matches how the article describes his workflows, which route to lawyers for approval rather than around them. In the conflict-of-interest workflow, for example, Claude analyzed employee submissions and sent recommendations to lawyers via Slack for approval.